**My understanding is that agent skills only make sense for programming tasks, since coding agents are what load them. Is that how Vercel sees it?**

No. Andrew Qu, Vercel's Chief of Software and the builder of the skills.sh registry of agent skills, told Anthropic that he had seen legal skills, marketing skills and sales skills. He put it broadly: "Anything that's a process someone wants to embed into an agent, I've seen people make a skill for." Qu rated these non-coding skills among the best and most novel use cases. His reasoning was tied to the progress of coding agents themselves: as they get so good at coding, they need to get better at other things too.